Sandbox pods on Yuki's cluster sometimes need three minutes to start because the image is large, and Claude Managed Agents (CMA) sessions run out of time before their pod is ready to collect work.

The setting to change is `-handoff-wait` in `cma-dispatcher`, the program that gives each CMA session a sandbox pod. It is the time allowed for a session to reach a running pod that collects its work item, and the default is `120s`. The queue's reclaim window is twice this value, so raising one lengthens the other:

```sh
cma-dispatcher -handoff-wait 240s
```

Two other timers are separate. `-api-request-timeout` (default `30s`) is how long one CMA API request may take before it fails, and `-sweep-interval` (default `5m`) is how often sandboxes are checked against the API.